**Advisor-side and buyer-side deals in Intralinks DealCentre AI: a comparison**

DealCentre AI is, in the words of its Claude marketplace listing, Intralinks' "AI-enabled dealmaking platform used for M&A due diligence, divestitures, and other secure financial transactions." The Intralinks DealCentre AI MCP (Model Context Protocol) server brings that platform's tools to Claude, and two of its transaction-management features are each tied to one kind of deal.

| | Advisor-side deals | Buyer-side deals |
|---|---|---|
| Supported action | Reviewing document activity | Submitting or proposing questions |
| Subject | What buyers and third parties have done with documents | Due diligence questions |
| Detail given | Views and downloads | Questions can be submitted or proposed |

The difference is one of direction. On an advisor-side deal, the server helps the user look at how buyers and third parties have been engaging with the documents. On a buyer-side deal, it helps the user put due diligence questions forward.

A third transaction-management feature is the creation of document requests, which the listing labels DRLs. These serve to chase down missing materials from counterparties. The listing describes them without attaching them to one kind of deal.

One rule applies in both columns. The listing says that every MCP tool call is scoped to only the documents the authenticated user is already permissioned to see in the platform. It gives an architectural reason: the AI capabilities are embedded natively in DealCentre rather than layered on as a separate integration.